The lead on a Claude-based fishing-forecast newsletter likes small repositories. Before he approves adding the new quality test, he asks his developer for real numbers on what it will weigh.

`/claude-api build-eval`, a command of the claude-api skill, gathers those numbers before asking whether to commit the eval. The method is to count files and bytes under `.claude/hillclimb/<flow>/` twice: once with the `traces/` folder of transcripts and once without it. The runner script and the input files are then added, wherever in the project they happen to live, because they are part of the commit too.

That yields two figures. The one without `traces/` is quoted as "N files, ~X MB" for the recommended commit. The one with `traces/` is quoted as "M files, ~Y MB" for the option that also commits transcripts. The lead can compare them directly.